**Q: I never ran `helm install` for our Claude Enterprise MCP tunnel; Argo CD deploys it. If a maintenance step doesn't mention Argo, does it simply not apply to me?**

It still applies. For a tunnel stack deployed with Argo CD or with `kubectl apply`, Kustomize included, the Helm instructions are the fallback. Where your tool has its own instructions, use those, and wherever it has none, follow the Helm version. Those commands use `values.yaml` and the name `mcp-tunnel` unless a step says otherwise, so substitute your install name if it differs.

One step is skipped outright by some installs. Every `kubectl apply` install uses your own server certificate, so it skips the check for automatic server certificate renewal, and you renew the certificate yourself.